A single logging routine can capture permission decisions for agent toolset, MCP, and custom tool calls in the Claude Managed Agents beta, no matter which policy is in force. The check is written onto `agent.tool_use`, `agent.mcp_tool_use`, and `agent.custom_tool_use` events, with the outcome in `evaluated_permission` and the deciding policy in `evaluation`. If the routine also runs against Amazon Bedrock, expect a gap: unless at least one custom tool on the agent sets a `permission_policy`, its `agent.custom_tool_use` events have no `evaluated_permission`.